**Finding the turn where models diverge**

In this Claude API history with thinking and prompt caching, the third line is safe for the cache and the last line is where results can differ:

```text
User: ["What's the weather in Paris?"],
Assistant: [thinking_block_1] + [tool_use block 1],
User: [tool_result_1, cache=True],
Assistant: [thinking_block_2] + [text block 2],
User: [Text response, cache=True]
```

Returning `tool_result_1` by itself keeps cached content valid. The closing text message either leaves both thinking blocks in context or causes them to be removed, according to whether the model keeps earlier thinking (Claude Opus 5.6 does by default). That final message is a non-tool-result user block.